A tabletop-campaign planner shortens long chats by pasting a home-made summary at the top, but users complain that Claude loses the exact wording of the riddle that they drafted two turns ago.

On-demand compaction, released in beta for the Messages API on the Claude API on September 14, 2026, supports a summary followed by untouched recent turns. The developer sends the older messages with the top-level `compaction` parameter and the `compact-2026-09-04` beta header, and receives a signed `compaction` block summarizing them. Later requests are then ordered like this:

1. The `compaction` block goes first, standing in for the messages that it summarizes.
2. Any recent turns worth keeping follow it word for word.

The riddle survives in the second part. On models with preserved thinking, the thinking inside those kept turns can stay valid as well.